Porting a request that contains `input_transformations` and `thinking.block_binding` from the Claude API to another platform does not change the beta name. Claude Platform on AWS, Amazon Bedrock and Vertex AI all use `thinking-binding-controls-2026-08-01`. Placement varies: an `anthropic-beta` header for Vertex AI and for Claude in Amazon Bedrock, but the body field `anthropic_beta` for Bedrock's InvokeModel API. Microsoft Foundry has not been verified either way. Together these two settings are the thinking block-binding controls.